**What does the legal-builder-hub setup say first? Is this where I get a contracts or litigation workflow?**

No, the hub itself isn't a practice-area workflow. The cold-start-interview skill of the `legal-builder-hub` plugin, in Anthropic's anthropics/claude-for-legal repository, begins with a preamble of three or four short lines. It explains that "`legal-builder-hub` is for finding, installing, and managing community-contributed legal skills." Anyone who came looking for a practice-area workflow is told to install one of the `legal-*` plugins directly. To see what is available, the preamble points to this command:

```
/legal-builder-hub:registry-browser
```

The preamble then describes the two setup lengths and asks whether you want the quick or the full version.